Not all Claude usage comes with an API key. Requests sent from the Claude Console have none, and neither do calls with a Workload Identity Federation token or Claude Code use after a keyless sign-in. Claude Managed Agents usage attributed to an Anthropic-managed service account also reports no key. The beta Usage and Cost Analytics API shows all of these with `api_key_id` set to `null`. To keep such usage in a report filtered by key, add a filter entry that has no value: `api_key_ids[]=`.